How Claude Code executes hooks internally is a client-specific implementation detail, and so is the equivalent machinery in any other host. Such host internals are deliberately left outside the effort to standardize interception in the Model Context Protocol (MCP). What gets standardized is the interface at the protocol level, and that is where the MCP Interceptors Working Group draws the line on its scope.